**Our eval scores have room to spare and the agent burns money on reasoning. My plan is to downgrade the model today. Objections?**

One: that's the last step, not the first. When thinking and tool calls dominate Claude API spend and the eval shows headroom, work in this order.

1. Lower `effort` on the model you already run.
2. Check whether a newer model exists in the same tier.
3. Only then drop a model tier, and sweep `effort` again afterward.

Unlike prompt caching or batch processing, which cut cost without lowering output quality, these moves always trade capability directly for savings. Step down a single notch, rerun the eval, read pass rate together with cost per task, and continue only if quality held.